CMEK on Claude Enterprise, meaning customer-managed encryption keys such as an AWS KMS key, is scoped to the entire organization and limited to one key. Once that key has been added, it can't be taken off the organization and no other key can take its place. If the key is deleted, the data it protects is beyond Anthropic's ability to recover.